**Q: My understanding is that the `google-ads` skill in Markifact's Claude plugin is reporting only, with no edits. Is that right?**

No, it covers edits too. The `google-ads` skill, part of the Google Ads by Markifact plugin in the Claude marketplace, works with Google Ads through Markifact. On the analysis side, its uses include Google Ads reports, account audits, search term reviews, wasted spend reviews and keyword research. Its uses also include changes to campaigns, ad groups, keywords, budgets and bids. Markifact's listing for the plugin says that every change waits for your approval.